An autoscaling rule for self-hosted Claude Managed Agents workers (beta) needs the count of items that are still unclaimed, and a health check needs the count of workers seen polling in the past 30 seconds. The queue stats supply both. The unclaimed count is `depth` (`Depth` in C# and Go). The polling count is `workers_polling`, written `workersPolling` in Java and PHP and `WorkersPolling` in C# and Go.